A bootcamp student wants to ask his mentor why a Claude Code task went sideways. The mentor asks two questions: what happened at each turn, and which release is installed? The student can answer neither from memory.

Two similarly named Claude Code CLI flags cover them. The first, `--verbose`, enables verbose logging and shows full turn-by-turn output. It overrides the `viewMode` setting for that session, so he doesn't need to edit his settings before rerunning the task:

```bash
claude --verbose
```

The second, `--version`, outputs the version number:

```bash
claude -v
```

The short form is easy to mix up. In Claude Code, `-v` stands for `--version` and prints the version number, so verbose logging needs `--verbose` spelled out.